**One failing Claude call from my PHP script showed up as three outgoing requests. Is that a bug in my code?**

Probably not, because three attempts matches the default behavior of the Anthropic PHP SDK. It retries certain errors up to two times, and the original request plus two retries makes three attempts in all.

These are the failures that it retries by default:

- Connection errors
- Timeouts
- 408 Request Timeout
- 409 Conflict
- 429 Too Many Requests
- 5xx server errors

If your call failed in one of these ways each time, the SDK sent the two extra requests itself. An `x-should-retry` header on the response takes priority over the status code in that decision. The `maxRetries` request option changes the number of retries or turns them off.